**FAQ: building an async tool loop for Claude in Go, Java and other languages**

Async tools on the Claude Messages API let an application answer a slow tool call immediately with a `tool_result` whose `status` is `"running"` and deliver the outcome later. They need no beta header of their own.

**Is there a starting program for my language?**
The docs tutorial "Build an async tool loop" has one in Python, TypeScript, C#, Go, Java, PHP, Ruby and Rust. For Go, add `?sdk_languages=go` to the tutorial's URL. The other values are `typescript`, `csharp`, `java`, `php`, `ruby` and `rust`.

**Why does the page show several code blocks?**
The program comes in five parts. They go into one file, in order.

**Is the program complete?**
No. Like the sample Python loop based on it, it omits five things to stay short:

1. progress updates
2. user messages after the first
3. handling of failed requests beyond the SDK's retries
4. the cases for server tools, the MCP connector and programmatic tool calling
5. the `thinking` and `fallbacks` parameters

**My request also uses the MCP connector. Will the loop work unchanged?**
The loop doesn't handle it. Combining async tools with the MCP connector, server tools or programmatic tool calling means adding the extra cases for requests that include server tools.

**What if one of my own tools throws an error?**
Answer the call with a `failed` result, whether a quick tool failed or a slow tool couldn't start, and keep the loop going. The tutorial's programs don't do this for tools that you add, so write that step yourself.